Someone on an individual Claude plan, or using Claude through a third-party deployment, cannot set up Claude as a taggable teammate in Slack on that basis. Only two plans qualify, Team and Enterprise. The product with this prerequisite is Claude Tag, which has Claude pick up work in a team's Slack channels using its own accounts in the team's tools.